**Missing "Export data" button on a Claude Team or Enterprise plan**

A Team or Enterprise member who wants to export their own Claude chats but finds no "Export data" button should check with an owner of the organization. Member exports depend on an organization setting that an owner has to turn on, named "Allow members to export their own data". With it enabled, members use the button in the same way as individual users. For a Primary Owner the button's absence is expected, as they export the whole organization's data instead.